Duplicate lines show up in a ski resort's staffing console each time its Python process reattaches to a running agent session. The developer wants each event handled once, with none lost.

The reconnect pattern for Claude Managed Agents (beta, header `managed-agents-2026-04-01`) calls `list` inside the `with` block, while the stream is already open and buffering. The history's IDs seed a set that filters the live events:

```python
with client.beta.sessions.events.stream(session.id) as stream:
    history = client.beta.sessions.events.list(session.id)
    seen_event_ids = {past_event.id for past_event in history}

    for event in stream:
        if event.type == "event_start" or event.type == "event_delta":
            continue
        if event.id in seen_event_ids:
            continue
        seen_event_ids.add(event.id)
        if event.type == "session.status_idle":
            break
```

The first check skips `event_start` and `event_delta`, since delta previews (text shown during generation) aren't enabled on this connection. The second drops events already seen, and new IDs join the set. With async tools, pending calls in the history need answers too.